**Accounting for words that the application never sent**

A developer budgeting a long-running agent on the Claude Messages API has two hidden items to consider, and they land in different columns. The input token count includes short additions that the API makes to results for slow calls, both running and late ones. The context window, but not the input token count, can also absorb a brief system prompt paragraph that might appear once the wait tool is declared. No application code produces or reads these additions; they come with async tools.